COBOL modernization differs fundamentally from typical legacy code refactoring, according to Anthropic's article "COBOL Modernization with AI: Breaking the Cost Barrier." Ordinary refactoring updates familiar code to use better patterns. A COBOL project instead involves reverse engineering business logic, untangling dependencies that evolved over decades, and translating institutional knowledge that now exists only in the code itself. The article says this work once required armies of consultants who spent years mapping workflows, which produced long timelines and high costs that few organizations were willing to accept.